**Can I stop a scheduled Claude Tag recap later?**

*I'm hesitant to set up a daily Slack rollup in case we're stuck with it posting forever. Is it permanent once scheduled?*

No, it isn't permanent. A daily recap counts as standing work in Claude Tag, meaning work that keeps running on a schedule, and scheduled work can be listed or canceled later. Suppose you set up a rollup with this message:

```text
@Claude every weekday at 9am, post a summary of open threads in this channel and anything that looks like it's waiting on someone.
```

Afterward you can list scheduled work to see what is set up, and you can cancel the rollup once it is no longer wanted. A one-off recap differs in that it returns a summary only once.